**March 2, 2026: authorization for joining outside meetings**

Beginning March 2, 2026, a Zoom Meeting SDK app that joins a meeting outside its own account must be authorized. Any one of three tokens serves: the On Behalf Token, the ZAK token (ZAK stands for Zoom Access Key), or the App Privilege Token, also called OBF. The requirement is worded in terms of meetings outside the app's account. This date and list of tokens are reported by zoom-meeting-sdk-windows, the Windows Meeting SDK skill in the Zoom plugin of Anthropic's knowledge-work-plugins repository.